**Reviewer's checklist: does a generated Canopy codebase follow its build plan?**

Anthropic's `riv2025-long-horizon-coding-agent-demo` repository, made for the AWS re:Invent 2025 demo and since archived, uses AWS Bedrock AgentCore and the Claude Agent SDK to build full-stack applications from GitHub issues. Its file `prompts/canopy/BUILD_PLAN.md` specifies Canopy, a JIRA-like project management app. These checks come from that plan.

**Shared contract**
- `shared/package.json` should match `{ "name": "@canopy/shared", "main": "src/index.ts" }`.
- Both frontend and backend should import request and response types from `shared/`. The plan's claim that contract mismatch is impossible at compile time rests on this.
- `shared/src/schemas/` should contain `common.ts`, `project.ts`, `issue.ts`, `sprint.ts`, `board.ts`, `comment.ts`, `search.ts` and `index.ts`, using the exact Zod schemas that the plan gives for Phase 1, the first coding step.
- `types.ts` should hold only `z.infer<>` types, and `endpoints.ts` should map each route's method, path and schemas.

**CDK stack, written in TypeScript**
- The DynamoDB table should be single-table with global secondary indexes.
- The Lambda function should run Node.js 20, and the API Gateway HTTP API should have CORS set for the frontend origin.
- An S3 bucket should hold static assets, and the CloudFront distribution should support SPA routing.
- IAM roles should be least-privilege.
- The outputs should be `ApiUrl` (the API Gateway endpoint URL), `FrontendBucketName`, `DistributionId` and `DistributionDomain` (the CloudFront domain name).

**Build and deployment**
- `npm run build` in `frontend/` should yield `dist/`.
- esbuild should bundle the Lambda handlers through CDK, and `cdk synth` should yield a CloudFormation template.
- GitHub Actions should deploy with `cdk deploy` plus an S3 sync.